**Which hooks ship with Hookify, and when does each one fire?**

Four hooks are included in the Hookify plugin from the Claude marketplace, and each runs at a different moment:

- `PreToolUse` runs before a tool call.
- `PostToolUse` runs after a tool call.
- `Stop` runs when Claude finishes responding.
- `UserPromptSubmit` runs when a prompt is submitted.

Two of the four are tied to tool calls, one on each side of the call. The remaining pair covers the moment a prompt is submitted and the moment Claude's response ends. Hookify itself is the plugin that lets users define behavioral guardrails for Claude in markdown files without writing code.